**Q: My agent tracks preferences for about forty projects. One `notes.md` with a heading per project, or a file each? I come from a world where fewer files is tidier.**

Use a file per project. In a Claude Managed Agents memory store (the public beta feature for text that persists across sessions), the recommended design is many small files instead of a few large ones.

There is also a hard ceiling. Each memory is a single text file, identified by its `path`, and it can be at most 100KB. That limit applies to each memory, so one shared `notes.md` would have to fit all forty projects within 100KB. Separate paths such as `/project_alpha.md` and `/project_beta.md` give every project its own memory with its own limit.